After an acquisition, a crop-forecasting company finds its engineers split across clouds: the original team buys through AWS and the newcomers work on Google Cloud. Both groups want to build an autonomous agent that prepares harvest reports, and the architect needs to know whether either group must change providers.

Neither has to. Claude Managed Agents, Anthropic's offering for creating autonomous agents, is available on four platforms:

- Claude API
- Amazon Bedrock
- Claude Platform on AWS
- Claude Models on Google Cloud (Anthropic managed)

The status is beta on every one of them. The AWS group has two options, Amazon Bedrock and Claude Platform on AWS, while the Google Cloud group uses Claude Models on Google Cloud (Anthropic managed). Teams on Claude Platform on AWS or the Google Cloud offering follow that platform's own setup steps and adapt the Claude API examples.